**Which `id` do I deduplicate Claude API webhook events on?**

*Two `id` fields, one at the top and one in `data`. Which is my idempotency key?*

Use the top-level one. In the Claude API's beta webhooks, the `id` on the `BetaWebhookEvent` envelope is a unique identifier for the event, provided for idempotency. The `id` nested in `data` means something else: it identifies the resource named by the prefix of `data.type`, so on a `session.running` event it is the session's ID. That nested field is also deprecated. Deduplicating on it would make different events about the same resource look like duplicates. A Python sketch:

```python
seen = set()

def handle(payload):
    if payload["id"] in seen:
        return
    seen.add(payload["id"])
    print(payload["data"]["type"])
```